Nadia's team published a written rule about what employees may paste into Claude, but a document on the intranet enforces nothing. She wants the rule applied as people work, with a record she can review later.

Cato Networks offers Cato AI Security, which integrates with the Claude Compliance API to secure, govern and audit all Claude interactions. It enforces real-time policies, prevents data leakage and maintains comprehensive compliance visibility. The Compliance API is the interface through which security platforms monitor Claude activity, available to Claude Enterprise plans and Claude Platform customers; prompts and model responses are not available through it for Claude Platform.

Nadia is an Admin on Claude Enterprise, so she does not see the Organization settings > API page at all. The Primary Owner must enable the API there. With an access key created, the Cato Networks setup guide takes over.